**Q: Why does the canva-creator skill schedule social posts in HubSpot but leave the email for me to send?**

The canva-creator skill in Anthropic's small-business plugin does not stage emails directly, meaning it doesn't queue them for sending the way it queues social posts in HubSpot. Claude drafts the email content, and the owner copies it into their own email tool when ready to send. The skill's boutique worked example gives the reason in Claude's Stage 4 handoff message: "We don't stage emails directly; that lets you preview the formatting in your sending platform first." That same message confirms that the social posts are scheduled in HubSpot and points the owner to the drafted June 5 email.